# Questions about changing EFS customer-owned storage

These answers cover Enterprise Frontier Safeguards (EFS, in beta) workspaces that use your own Amazon S3 bucket for Sealed Safety Data and, optionally, Transcripts and Safety Cases.

**Can I move from Amazon S3 to Google Cloud Storage?**

Talk to your Anthropic account team about that move, because the number of buckets is limited by Anthropic.

**Is anything different on Claude Platform on AWS?**

Yes. Ask your Anthropic account team before you change your bucket, whatever the destination.

**What is the Admin API sequence for moving to a new bucket?**

The new bucket has to be registered and then activated. After that, send the workspace attach request with the new bucket's ID. A workspace whose `transcripts_storage` field names the old bucket needs that field set to the new ID within the same request.

**Can I stop Transcripts and Safety Cases while Sealed Safety Data continues?**

Yes. In the Claude Console, choose **Not copied to your storage** under **Safety Case and Transcript storage**. As long as the bucket still receives Sealed Safety Data, skip the remaining retirement steps: leave the storage destination in place and leave Anthropic's access intact.

**Does the bucket empty out when I stop using it?**

No. Transcripts and Safety Cases that are already there stay until your lifecycle rules expire them. Sealed Safety Data stays after Anthropic's access is removed, until you delete it.